**Search result blocks on Claude Platform: an introduction**

Retrieval-Augmented Generation (RAG) is a pattern in which an application retrieves passages from its own documents and gives them to a model, which answers from them. Users of such an application often want to know which document supports each statement. The Claude API meets this need with search result content blocks, whose `type` is `"search_result"`. Claude cites these blocks the same way it cites web search results, except that the material is yours: every citation carries the source and the title that you supplied.

Content reaches Claude by one of two routes. In the first, a custom tool that you defined returns the blocks. The tool fetches content at runtime, which is the basis of a dynamic RAG application. In the second, you place the blocks directly in a user message as top-level content, which fits material that was fetched in advance or cached.

A block has four required fields. `type` must be `"search_result"`, `source` is a string that identifies where the content came from, `title` is a descriptive string, and `content` is an array of text blocks.

```json
{
  "type": "search_result",
  "source": "https://example.com/article",
  "title": "Article Title",
  "content": [
    {"type": "text", "text": "The actual content of the search result..."}
  ],
  "citations": {"enabled": true}
}
```

The `citations` object in this example is optional, and citations are off unless it enables them. Once they are on, supported models such as `claude-opus-5` need no instruction to cite. You ask the question, and citations appear on those text blocks of the response that draw on your content.